**Q: `claude --cloud <session-id>` said it couldn't verify my organization's policy. Does that mean my company has blocked Claude Code cloud sessions?**

That message doesn't say so. `Couldn't verify your organization's policy for cloud sessions. Check your network connection and try again.` means Claude Code hasn't finished loading the policy. It won't presume cloud sessions are permitted, so it declines to send. Check your network and retry.

A related message, `Cloud sessions aren't available:` followed by a cause, means loading the policy failed outright. The text after the colon describes the failure, so act on what it names.

When the policy really is off, the error reads `Cloud sessions are disabled by your organization's policy. Contact your organization admin to enable them.`